**I'm not an admin in our Claude Console org, so a Console Admin API key is off the table for me. Can I get around that by signing in with the `org:admin` scope instead?**

No, the same requirement applies. Signing in with the `org:admin` scope to use the Admin API takes the admin organization role, just as creating a Console Admin API key does. A user without that role can't obtain the access token.

For those who do hold the role, the token goes in the `authorization: Bearer` header. It is the only credential that the service-account, federation-issuer, and federation-rule endpoints accept, and by default the same holds for sensitive actions in a Console organization, such as inviting a member.